A Claude API key is a prerequisite for the Claude Academy course "Claude on Google Cloud", even though the course is about using Claude models through Google Cloud's Agent Platform. Learners need the key in addition to their Google Cloud account. The reason lies in the Model Context Protocol section, whose project calls the Claude API directly.